**Which beta header values a Terraform deployment listing sends**

The value `managed-agents-2026-04-01` is always present in the `anthropic-beta` header when the Anthropic Terraform provider lists Claude Managed Agents deployments through `anthropic_beta_deployments`, so it does not have to be configured. The provider's `betas` values are sent as well. Any further header values for this data source go in its own optional `betas` argument, a list of strings.

```hcl
variable "extra_betas" {
  type = list(string)
}

data "anthropic_beta_deployments" "list" {
  betas = var.extra_betas
}
```